**Q: I work at a startup, and it feels like getting people on board with AI agents is harder for us than for big companies. Is that borne out anywhere?**

It matches what the 2026 State of AI Agents Report on claude.com found. The report says smaller businesses were significantly more likely to struggle with the human side of adoption. Asked which challenges they had encountered or anticipated in deploying AI agents, 51% of startups and small and mid-sized businesses (SMBs) cited employee resistance or training needs. The figure was 38% for mid-market companies and 36% for enterprises, against 39% across all respondents. For startups and SMBs, it was the most-cited challenge on the list, ahead of cost of implementation at 48%.